Microsoft Ads Optimizer is a plugin that Automations.app makes and lists in the Claude marketplace. It works on Microsoft Advertising campaigns, also known as Bing Ads, and does four kinds of work: it audits the campaigns, looks for waste in search terms, validates Universal Event Tracking (UET) and conversion tracking, and drafts pay-per-click (PPC) improvements. Those drafted improvements cover Search, Shopping and Performance Max campaigns.